Before a developer writes code for a Zoom Team Chat integration, one decision comes first: which of two distinct APIs to use. The choice is between the Team Chat API and the Chatbot API, and each serves different use cases. This advice comes from the API Selection Guide in the team-chat skill of the Zoom Plugin, found under `partner-built/zoom-plugin` in the knowledge-work-plugins repository that Anthropic publishes on GitHub.